**Q: My Claude Code notification hook pings me for everything. How do I make it fire only for permission prompts?**

Add a matcher. For the `Notification` hook event, the matcher filters on notification type, and omitting it fires the hook on every notification. Set `"matcher": "permission_prompt"` for permission prompts only, or list several types, as in `permission_prompt|idle_prompt`.

Notification type values include:

- `permission_prompt`, `idle_prompt`
- `auth_success`, `auth_storage_failure`
- `elicitation_dialog`, `elicitation_url_dialog`, `elicitation_complete`, `elicitation_response`
- `agent_needs_input`, `agent_completed`
- `quota_auto_resume_fired`, `quota_auto_resume_stale`, `quota_auto_resume_disabled`
- `plugin_notification`

These names contain only letters and underscores, so Claude Code compares them as exact strings, and either `|` or `,` can separate them.